# Who does what: Claude, the application and the Messages API

Three parties share an async tool call on the Claude Messages API. Async tools, a stable feature on supported models such as `claude-fable-5-1`, let a slow tool run while the conversation continues.

**Claude** opens the exchange with a `tool_use` block. After hearing that the call is running, it carries on with other calls or replies, then either ends its turn or waits. To wait, it calls the wait tool, which it does when nothing remains to do or say until a result arrives. Once the outcome comes in, it answers.

**The application** carries the operational load:

- It declares the wait tool in `tools` and answers calls to it.
- It starts the slow work and immediately returns a `tool_result` block with `status: "running"`.
- It keeps track of which calls are still running.
- It does the actual waiting.
- It sends each outcome in another `tool_result` block when ready.

**The API** reads each call's state from the conversation and from nowhere else. No connection stays open during a wait, no timeout is measured, and running calls aren't reported.

Storage follows a similar pattern. Without a message thread, async tools add none of their own, and the feature is eligible for zero data retention (ZDR), subject to restrictions for Covered Models. A conversation on a message thread falls wholly under that thread's retention, including its running calls, and threads aren't ZDR eligible.

A developer who would rather not own the application column can use async tools in Claude Managed Agents, where Anthropic runs the tool loop.